A developer who wants to see dependency risks, duplication metrics, coverage, open issues or quality gate status without leaving the terminal can ask for them on demand. The means of doing so is a set of slash commands, typed commands that begin with a forward slash, such as `/sonarqube:quality-gate`. They come with the SonarQube plugin, which SonarSource makes for the Claude plugin marketplace.